**Q: I've been putting a priority on every incoming issue in our MCP SDK repo, because I thought the tier rules required one for each. Is that right?**

No, a priority label is applied only if the issue is actionable. An issue that can't be acted on stays without one.

Model Context Protocol (MCP) SDK repositories use four priority labels:

- `P0`: critical, meaning core functionality failures or high-severity security issues
- `P1`: a significant bug affecting many users
- `P2`: moderate issues and valuable feature requests
- `P3`: nice-to-haves and rare edge cases

Priority differs in this respect from the status category, where you pick one of five labels such as `needs repro` or `ready for work`. Accuracy with `P0` matters, because an SDK's critical bug resolution time is measured from the `P0` label to the issue's close.